**Q: Before I pitch this to my team, can I say the agent in the oncall-kit example never touches production, not even to install alerts?**

For that example policy, yes. The read-only guarantee in the fictional examples/run1-webshop/ONCALL.md of anthropics/oncall-kit states that the agent never changes the state of any monitored system and that humans perform all mitigation. Its only outputs are messages in the channel, entries in the log files `lessons.md`, `paging-log.md` and `eval/shadow-log.md`, updates to the opted-in "Checkout weather" canvas, proposed diffs as PRs, and pages. Alert-rule proposals arrive as paste-ready Grafana alert-rule YAML, and the install mode is "human installs," the default, which keeps the kit fully read-only.